**Q: I work with GraphQL a lot. How exactly does the TRES transaction story skill look up a transaction from its hash?**

The `tres-tx-story` skill in the TRES Finance plugin for Claude Code sends a query named `GetTransactionByHash`. It passes the user's hash as the `identifier` argument, limits the lookup to one result, and sets the currency variable to `"usd"`. Here is the query, trimmed to a few of the fields it selects:

```graphql
query GetTransactionByHash($hash: String!, $currency: String) {
  transaction(identifier: $hash, currency: $currency, limit: 1) {
    results {
      id
      identifier
      platform
      timestamp
      success
    }
  }
}
```

The variables are `{ "hash": "<user_provided_hash>", "currency": "usd" }`. The full query also selects addresses, contract details, classification and the `children` sub-transactions.